**Briefing: why Cursor builds on Anthropic**

*The company.* Anthropic's customer Q&A with co-founder Michael Truell describes Cursor as an AI coding platform used by software engineers at more than 60% of the Fortune 500. Those engineers use it to build and ship production software, and increasingly they do so by directing coding agents rather than writing every line by hand.

*Reason one: a model evaluation.* Cursor's early defaults were other models. Truell said the change came after a couple of people on the team compared what the market offered through offline evals, internal dogfooding and A/B tests. Their finding was that Claude Sonnet 3.5 was a big jump. Cursor acted quickly, and Truell regarded that moment as the beginning of several years of improvement with each later model.

*Reason two: API features.* Two features of Anthropic's API mattered for agentic coding, according to Truell. The first was prompt caching, which he called "incredibly important" for models doing longer and longer range work. The second was access to fast versions of Anthropic models, which he said had been big for making coding agents useful.

*Reason three: the company's principles.* Asked what drove the choice with models set aside, Truell said Anthropic's commitment to principles is well known on the safety side and also extends to how it serves customers. In his words, "From the start, there's been a commitment to really being a platform that folks can build lasting businesses on top of, and that comes from being principled."